**Protecting other sessions while you kill processes**

Work that belongs to a different session ends if this command lands in that session's pod on a self-hosted Claude Managed Agents Kubernetes cluster:

```bash
kubectl -n cma exec <pod> -c worker -- /bin/sh -c 'kill -KILL -1'
```

So learn who owns each `Terminating` pod first. The owner's ID is on the `assigned session` line of the `fetch` container's log:

```bash
kubectl -n cma logs <pod> -c fetch | grep "assigned session"
```

Adding `--previous` after `fetch` is the fallback when no line appears. If both attempts show no ID, handle the pod as belonging to your session.